**Q: I came across SEP-1046 while researching machine-to-machine auth for MCP. Can I treat it as the spec and build straight from it?**

Use it for background, but not as your rulebook. SEP-1046, titled "Support OAuth client credentials flow in authorization", is a Standards Track proposal for the Model Context Protocol (MCP). Darin McAdams created it on 2025-07-23, and it has since reached Final status. A Final proposal is preserved as a historical record of the design as it was accepted, so any protocol changes made after finalization do not appear in its text. For the authoritative requirements, check the current MCP specification and its changelog. SEP-1046 remains useful for understanding why the OAuth client credentials flow was proposed and how its options were chosen.